Technicians using an HVAC troubleshooting assistant report every unanswered question as "it said no," and the developer expected a backup model to cover all of them. On the Claude API, those reports hide four different outcomes, and only one of them triggers fallback, which is the retry of a declined request on another model.

A safety classifier's refusal is a 200 response with `stop_reason: "refusal"`, and it does trigger fallback. Claude declining in its own words is also a 200, but with ordinary text, and no fallback follows. A rejection by input or copyright validation is a 400 error. A rate limit, overload, or server error is a 429, 529, or 500 error. Neither error group triggers fallback.

Even the first kind has an exception: server-side fallback doesn't retry a classifier's refusal that falls in an excluded category.